**One pass over a blocking Claude stream, two results**

A console tool written with the synchronous client of the Anthropic Java SDK can echo Claude API text as it arrives and still end up with a complete `Message`. Printing uses `contentBlockDelta()` and `delta().text()` to pull out the text deltas, the small pieces of new text. Recording happens earlier in the pipeline, where each event reaches a `MessageAccumulator` through `Stream.peek()`.

```java
MessageAccumulator acc = MessageAccumulator.create();

try (StreamResponse<RawMessageStreamEvent> streamResponse = client.messages().createStreaming(params)) {
    streamResponse.stream()
        .peek(acc::accumulate)
        .flatMap(event -> event.contentBlockDelta().stream())
        .flatMap(deltaEvent -> deltaEvent.delta().text().stream())
        .forEach(textDelta -> IO.print(textDelta.text()));
}

Message message = acc.message();
```